Kai's platform, an AI-native cybersecurity system that uses Claude as its analysis layer, runs the entire exposure management cycle. It autonomously pulls from scanners, logs, asset inventories, and threat feeds, and multiple investigative agents correlate that data to separate true exposures from noise. Kai then scores severity in the context of the environment, assessing network reachability, vulnerability chaining, and real-world exploitability. Validated exposures get remediation plans routed to the responsible owner, with ticketing and verification built into the pipeline.